A tutoring app runs its chats on Claude Sonnet 5.5 at `low` effort with `thinking: {"type": "between_tools"}`, the setting that skips up-front thinking. Its developer wants the model to work harder on the one turn where a student submits a tough proof. She attaches a per-message `output_config.effort` of `high`, and the Claude API returns a 400 error.

Under `between_tools`, Claude Sonnet 5.5 holds one effort level for the whole conversation. A per-message `output_config.effort` that doesn't match the level currently in effect is rejected with a 400.

Varying effort from turn to turn requires adaptive thinking. After switching, she can use per-message effort, a beta feature that keeps the prompt cache. She inserts a change to `high` ahead of the proof and a change back to `low` once Claude has answered, because each change lasts until another replaces it.